**Questions and answers about the CARTO listing in the Claude marketplace**

*What is CARTO, and who is it for?*
CARTO is listed as "The Agentic GIS Platform", where GIS means geographic information system. It offers enterprise teams geospatial application development, visualization and spatial analysis. CARTO's listing says that its Agentic GIS platform delivers those capabilities through AI tools the organization is already using.

*Can Claude run a process that a team has defined for itself?*
Yes. Teams using the CARTO MCP Server, through which Claude works with CARTO, can publish CARTO Workflows as tools. Claude can then run data preparation and analysis processes built around the team's business logic and its own data.

*Do workflows and maps stay governed by CARTO when Claude handles them?*
According to CARTO, they do: both maps and workflows remain governed CARTO assets.

*Whose permissions does Claude use, and who is an action attributed to?*
CARTO says that Claude operates with the permissions the user already has. It also says that actions are logged and can be attributed to the user.

*Which listed tools deal with queries and data?*
Six do. For queries, the listing names `execute_query` and `execute_async_query`. For data, it names `explore_data`, `import_data` and `export_data`. The sixth is `export_activity_data`, which is a separate tool from `export_data`.